Zoho Desk is a plugin listed in the Claude marketplace under the description "Zoho Desk MCP for Customer Support Automation". Its listing says that it automates Zoho Desk customer support workflows, and it does so through a set of MCP tools, which are named operations made available to Claude. Those tools cover three areas: managing tickets, managing contacts and managing knowledge base articles.